An hour after a freight brokerage disabled a fired agent's company login, a colleague noticed the agent apparently still using Claude in an open browser tab. The developer of the brokerage's termination tool had assumed that one switch was enough.

Disabling an identity provider account alone might not end sessions that are already open. Keeping someone out of a Claude Enterprise organization takes three steps, in this order:

1. Sign the person out of the identity provider.
2. Sign them out of Claude with the Admin API's sign-out endpoint (in beta), `POST /v1/organizations/users/{user_id}/sign_out`.
3. Remove them with `DELETE /v1/organizations/users/{user_id}` or, if the organization requires single sign-on, disable their identity provider account.

Both requests need an Enterprise Admin API key with the `write:members` scope. Where SCIM provisioning manages membership, the removal returns 400. Step 2 alone is not a lockout, because a signed-out member can sign in again right away.